**A monitoring panel that shows only half the picture**

For a survey-analysis product, a developer built a health panel with two gauges: creates per minute and reads per minute against Claude Managed Agents (in beta). Both sit far below their ceilings, so she tells her manager that nothing stands in the way of signing a much larger client.

The gauges track real limits. Each organization gets 300 requests per minute on create endpoints (such as agents, sessions, and environments) and 1,200 requests per minute on read endpoints (such as retrieve, list, and stream). Those two numbers are not the only constraints, though. Organization-level spend limits and usage-tier rate limits also apply to Managed Agents usage.

Before confirming capacity, she should look up her organization's spend limits and the rate limits of its usage tier, then compare the new client's expected load with those as well.